The Claude for iOS app runs on iPadOS as well as on iOS. Its current support for iPadOS begins at version 18.0 and covers the versions above it, which matches the 18.0 minimum that applies on iOS. Releases of iPadOS before 18.0 are outside the supported range.